**Choosing a minimum SDK version for an AWS team**

Grace leads a team that calls Claude through Amazon Bedrock from Python. Developers switch profiles by editing their environment before each run, and they rebuild the whole client whenever one job needs different settings. She wants to set a version floor that removes both chores.

The Bedrock client of the Anthropic Python SDK grew in stages. It gained the Messages API in version 0.18.0 (2024-03-04). Version 0.25.0 (2024-04-09) added `copy` and `with_options`, which address the rebuilding. Version 0.35.0 (2024-10-04) added a `profile` argument to the client, so the profile can be passed in code.

A floor of 0.25.0 would cover messages and the two methods but not profiles. Grace sets it at 0.35.0, the first version with all three.